A chess-coaching site streams move commentary from the Claude API. Its developer wants to recognize one exact cause of a mid-stream failure, and a branch for that cause's exception class doesn't catch it.

Such failures arrive as error events, which can carry an error code. Code reads it from the general stream error with `error_code` (Python), `errorCode` (TypeScript), `ErrorCode` (C#), `errorCode().orElse(null)` (Java), `getErrorCode()` (PHP), `ErrorCode()` (Go) or `error_code()` (Rust), then compares it with the wanted code. With the latest Python SDK, for the monthly spend cap:

```python
client = anthropic.Anthropic()

try:
    with client.messages.stream(
        model="claude-opus-5-6",
        max_tokens=1024,
        messages=[{"role": "user", "content": "Comment on 1. e4 c5."}],
    ) as stream:
        for text in stream.text_stream:
            print(text, end="", flush=True)
except anthropic.APIStatusError as e:
    if e.error_code == "enforced_spend_limit_reached":
        print("\nMonthly spend cap reached:", e.api_message)
    else:
        raise
```

Ruby compares with `:enforced_spend_limit_reached`, Go with `anthropic.ErrorCodeEnforcedSpendLimitReached`, and Rust with `ErrorCode::EnforcedSpendLimitReached`. Not every error event has a code.